For learning responsive patterns or producing boilerplate code, Anthropic's October 10, 2025 article "Build responsive web layouts" points to a tool that runs in any browser with nothing to install. The developer pastes in the requirements for a layout, and the reply is complete HTML/CSS that includes viewport configuration and media queries, the rules that adapt styles to screen width. That tool is Claude.ai.